krea-marketing is the skill in the Krea plugin for Claude that handles marketing and paid-social creative. Its description names packaging design and mockups, product photoshoots, and marketplace cards among its uses. It also lists static, UGC, and video ads, along with campaign key visuals, ad storyboards, and product launches.